**Which line of a quote request matters most?**

When a plant sends suppliers a quote request package, one line has the most leverage and is also the one that buyers omit most often: the instruction telling suppliers what shape their bids must take. That ranking is the view of the bid-comparability reference in Claude for Manufacturing's supplier-quote-request skill, which names this line the response specification and describes it as making bids comparable by construction.